**New to Claude Code here. If I hit Esc to stop Claude, do I lose the messages I queued up? And does the thing I'm still typing get sent?**

No on both counts. `Esc` interrupts the turn Claude is working on. The entries you queued earlier, by pressing `Enter` while Claude was busy, are kept, and Claude Code sends them straight away. Your draft, meaning the text still in the input box, is not submitted.

Keep in mind that `Esc` won't cancel the queue. If you want queued messages gone, take them back first by pressing `Up` from the first line of the input box and then clearing the box.